Webhooks for Claude Managed Agents have covered the agent, deployment, and deployment run lifecycle since June 30, 2026. An application that receives these events can react to changes without polling for them. Examples include a newly published agent version, a deployment that has been paused, and a scheduled run that failed. The events fall into three groups: agent events, deployment events, and deployment run events.